**Our backend is Python and our tooling is TypeScript. Does creating a Claude Managed Agents agent with dynamic workflows differ between the two SDKs?**

Only in syntax. Both call `client.beta.agents.create` and pass a `multiagent` block of type `multiagent_20261001` with `workflows` enabled, which lets the agent start background runs of many agents.

```python
agent = client.beta.agents.create(
    name="Contract Reviewer",
    model="claude-opus-5-6",
    system=...,
    tools=[...],
    multiagent={"type": "multiagent_20261001", "workflows": {"type": "enabled"}},
)
```

```typescript
const agent = await client.beta.agents.create({
  name, model, system, tools,
  multiagent: { type: "multiagent_20261001", workflows: { type: "enabled" } },
});
```

Fill `system` with a prompt that says when to start a run. The SDK sets the `managed-agents-2026-04-01` beta header automatically. The Python SDK needs version 1.13.0 or later for these types, and Amazon Bedrock takes only the `coordinator` type.